**Max number of cache breakpoints in one Claude API request? And why would I want more than one?**

Four in total. A cache breakpoint is a `cache_control` field set to `{"type": "ephemeral"}` on a block, and prompt caching stores Claude's work up to and including that block.

Several breakpoints give you flexibility when different parts of a request change. For example, you might put one on your last tool definition to cache the tools and another partway through the conversation history. Claude processes tools first, then the system prompt, then messages. If a later request has different messages but the same tools, the content through the tool breakpoint is still identical and can be read from the cache.